`NO_PROXY`, `HTTPS_PROXY`, and `HTTP_PROXY` change the proxy settings that Claude Desktop passes to local Code tab sessions. Administrators deploy them in the `env` block of Claude Code's managed settings, as one of two sets:

* `NO_PROXY` alone, to bypass Desktop's proxy for some hosts
* `HTTPS_PROXY`, `HTTP_PROXY`, and `NO_PROXY` together, to change the proxy address

Both sets require Claude Desktop v1.44121.0 or later on developers' computers.